Slack threads turned out to be the main channel through which Ramp's background agent gained users, according to Staff Software Engineer Austin Ray. An employee would join a colleague's thread and tag the agent to help, and the colleague would see what it could do. Typical requests in these conversations are to handle something, investigate it, or put up a pull request. Ray told Boris Cherny in Anthropic's Office Hours series that the agent is accessed through the web and that many people kick off work from Slack. The agent is Inspect, and the mention used is @Inspect.